Design and execution are split between two components in the Claude marketplace's Timebase Atlas plugin. Starting from a confirmed domain summary or brief, designing an ontology or shared library, with existing domains and libraries inspected through the Atlas MCP tools and library vocabulary reused, falls to architect. Once a plan is approved, creating the domain or library, adding imports and defining entity types, enumerations, properties and data types through the Atlas MCP write tools falls to builder.